Dmitri, a database administrator at a furniture retailer, is designing the table that will hold the company's phone records. Different teams have named their identifier columns differently over the years, and with the phone provider renaming things too, he wants one agreed set of columns.

The Zoom Phone migration notes in the Zoom plugin, a partner-built Claude plugin in the anthropics/knowledge-work-plugins repository, address this in their compatibility strategy. They recommend standardizing storage on three fields:

```
call_id
call_history_uuid
call_element_id
```

Two of these match path parameters in the replacement endpoints from the notes' API migration map: `GET /phone/call_history/{call_history_uuid}` and `GET /phone/call_element/{call_element_id}`. Storing values under those names keeps Dmitri's table aligned with the identifiers that the new requests take. He adds the three columns and asks each team to write to them.